**Position prefix in oversized-image errors**

The position prefix, such as `messages.0.content.0`, is the leading part of a Claude Messages API error that points to a content block. For images that set `"oversized_image": "error"` in `transformations`, only embedded base64 images receive it. An image supplied by URL or file ID is checked after its bytes have been fetched. Its rejection has the same wording without the prefix, so it does not identify which image failed.